Grace wrote a fix that will make some existing setups behave differently, and she explained the effect at length in the description of her submission. She titled it "cleanup". A colleague asks whether people reading about the next release will learn anything from that word.

They won't. In Claude Code Action, the project in anthropics/claude-code-action, pull requests that carry the `breaking-change` label go in their own section of the release notes, and the release title says `(breaking changes)`. The label marks changes that could make a currently working workflow fail or behave differently after upgrading, with no change on the workflow's side.

The release notes show only the pull request's title, so Grace's long description will not appear there. The contributing guide asks authors to make the title say what changes, and she rewrites "cleanup" to name the behavior that is different.